**`--cwd` and `-e` in the MCP Inspector**

`--cwd <path>` sets the working directory for a stdio server process, and `-e <KEY=VALUE>` sets an environment variable for a stdio server. `-e` is repeatable, so several variables can be given in one command. Both flags are available in the web, CLI, and TUI clients of the Model Context Protocol (MCP) Inspector, with no differences among them.

```bash
mcp-inspector node build/index.js --cwd ./my-server -e KEY1=one -e KEY2=two
```